Events and streaming in Claude Managed Agents covers the stream's multiple event types together with three practical concerns: stream-first ordering, reconnect and dedupe handling, and steering patterns. Dedupe is short for deduplication, and it is paired with reconnecting. Observability is a separate area of Managed Agents, through which logging, tracing and usage telemetry are exposed.